A developer who inspects the `usage` object of a Claude API response hoping to read the tokens left in an agentic loop's budget will find nothing there, and no SDK accessor exposes the number either. Client-side tracking means adding up token usage over the loop's requests, or supplying a self-computed value through `remaining` when the budget is carried across compaction. The hidden figure is the countdown of the beta task budgets feature, which only Claude sees.